An engineer at a community radio station has wired an AI model to the station's episode archive. Searches return thousands of entries at once, and when a call fails the model sees only the word "error".

The mcp-builder skill in Anthropic's anthropics/skills GitHub repository sets out how tool code should behave. The skill guides work on MCP (Model Context Protocol) servers, which let LLMs interact with external services through tools. Each implementation should use async/await for I/O operations, handle errors properly with actionable messages, and support pagination where applicable. When using modern SDKs, it should return both text content and structured data.

The skill describes actionable error messages as ones that guide agents toward solutions with specific suggestions and next steps. The engineer's search tool would therefore return results in pages and replace the bare "error" with a message that says what to try next.